A developer wiring a dog-grooming booking app to her local agent server has one key from the Claude Console, starting with `sk-ant-`. She has pasted it everywhere a key is asked for, including her own app's requests to the local server.

A Docker Compose stack for self-hosted Claude Managed Agents involves two separate keys, each for a different connection:

| Variable in `.env` | What it holds | Who sends it |
|---|---|---|
| `ANTHROPIC_API_KEY` | A Claude API key from the Claude Console | The server, for model calls |
| `CMA_SERVER__API_KEY` | A generated server API key | Applications, to the self-hosted server |

Her Console key belongs only in the first row. The booking app should send the second. One detail confuses people: in a terminal used for the `ant` CLI, the variable named `ANTHROPIC_API_KEY` is set to the server API key.

```bash
export ANTHROPIC_API_KEY=$(grep '^CMA_SERVER__API_KEY=' .env | cut -d= -f2)
```